**Range and delay limits of the usage report for user profiles**

The usage report, part of the beta Usage and Cost Analytics API, shows what share of requests carried a user profile ID when grouped by `user_profile_id`. That ID attributes a request to an end customer, and this measurement works on the Claude API and Claude Models on Google Cloud (Anthropic managed). A long range can time out, and it also counts traffic from before you started sending IDs. Data typically appears within 4 hours and can take up to 24 hours.